**Our company sends all AI traffic through Amazon Bedrock, and nobody here has a Claude login. Does that rule out Claude for Word?**

It doesn't rule it out. Claude for Word, the add-in that brings Claude into Microsoft Word, can be deployed by your admin without individual Claude accounts when the organization routes its AI traffic through a third-party platform. Four routes qualify: Amazon Bedrock, Google Cloud Vertex AI, Microsoft Foundry, and an LLM gateway.

One consequence to expect is the model list. With any of these connections, the models available in the add-in come from that platform and your admin's configuration instead of from Claude.ai model access settings. Ask your admin to handle the deployment.